On Windows with no `git` available, onboarding a Code-with-Claude Makers Cardputer begins by downloading a zip of moremas/build-with-claude in PowerShell. The archive is stored as `bwc.zip`, unpacked with `tar`, and the extracted folder is renamed to `build-with-claude`:

```
curl.exe -L -o bwc.zip https://github.com/moremas/build-with-claude/archive/refs/heads/main.zip; tar -xf bwc.zip; Rename-Item build-with-claude-main build-with-claude
```

Claude takes this Windows variant from the first step of the `/maker-setup` slash command, which ships in the cwc-makers plugin of the anthropics/claude-plugins-official repository.